**Q: I thought Claude Desktop always held the first message of an SSH remote session for about 30 seconds so slow MCP servers could start. Mine didn't wait. Is that a bug?**

No, the behavior depends on your version. In Claude Desktop 20.10192.0 or later, the first message of a new session can be sent without a server that needs more than about five seconds to start. The server isn't lost for the session: after it connects, Claude can use its tools in a later message.

The wait you remember, up to about 30 seconds for such a server, applies in two situations. It holds in versions earlier than 20.10192.0, and it holds where tool search is off.